**Worked example: the state of one Claude API telemetry destination over time**

Suppose an organization has a telemetry destination, an OpenTelemetry destination that the Claude API exports spans to. Its state, `TelemetryDestinationState`, is either enabled or disabled and says whether it receives deliveries. A caller can set either state. All caller changes below use the update endpoint, which handles settings, state, and the workspaces that a destination covers:

```
POST /v1/organizations/telemetry_destinations/{destination_id}
```

**First, the API disables it.** No caller has acted, because in some cases the API disables an enabled destination on its own. Here the disabled state carries the `reason` `sustained_failure`.

**Second, an administrator sends an update that sets `disabled`.** The destination was already disabled, so it keeps `sustained_failure` as its reason. The administrator could not have supplied another one: `TelemetryDestinationStateParams` sets the state by `type` alone, and only the API sets `reason`.

**Third, the administrator changes a setting and sets `state` to `enabled`.** This reverses the disable, as it does for every automatic disable. The delivery health fields, which hold the most recent delivery results that the API records, are not reset by the configuration change or by the state change. When those fields later change, the destination's `updated_at` is unaffected.

**Finally, the destination is retired.**

```
DELETE /v1/organizations/telemetry_destinations/{destination_id}
```

This deletes the destination and its workspace list together.